**Q: I'd like Claude to use only a handful of our vendor portals when it browses for people in Claude Desktop on third-party (3P). Can I do that, and do I need one list for the Chrome extension and another for the built-in browser?**

A: You can, and the site permissions are shared. In **Organization settings** on claude.ai, open the **Claude in Chrome** page. There you choose between two approaches: Claude in Chrome works on every site except the ones you block, or it works only on the sites you allow. For your portals, pick the second approach and enter them with the **Add websites** button. The built-in browser in Claude Desktop on 3P uses these same site permissions for your organization.